Ngozi keeps an inventory spreadsheet of her biotech team's resources. After her script creates a new area for a research group, she wants to record its identifier and creation time without looking them up separately.

The reply to the call already has them. A successful request to the Claude API's beta Create Workspace endpoint (`POST /v1/organizations/workspaces`) returns HTTP 200 with a Workspace object, marked by `"type": "workspace"`. An excerpt looks like this:

```json
{
  "id": "wrkspc_01AbCdEfGhJkLmNpQrStUvWx",
  "created_at": "2024-10-30T23:58:27.427722Z",
  "name": "Workspace Name",
  "type": "workspace"
}
```

Her script reads `id` and `created_at` from that body. The full object also contains `archived_at`, `compartment_id`, `data_residency`, `display_color`, `external_key_id`, `tags` and `user_profile_id`. The `archived_at` value is `null` when the Workspace is not archived, and `user_profile_id` is null when it has no user profile.